**HTTP 400 from the data controls API before approval**

HTTP 400 is what the beta data controls API returns when a platform tries to set an end customer's own key or bucket too early. This applies to Enterprise Frontier Safeguards (EFS, beta) on Claude Models on Google Cloud (Google managed), where a platform serves Claude to end customers. The error persists until two things are both true:

1. The end customer has proved ownership of the Google Cloud project that holds the key or bucket.
2. Anthropic has approved the end customer.

Meeting only one of them leaves the 400 in place.